**Worked example: the first three steps of assessing one system**

Suppose a team runs `/code-modernization:modernize-assess billing`, using Anthropic's code-modernization plugin for Claude Code, where `billing` is a legacy system. This is Single-system mode, and the command tells Claude to proceed as follows.

**Before starting.** The code is expected at `legacy/billing`, often a symlink, so Claude reports its target with `readlink legacy/billing`. Had the path been missing, the command would stop and point to `/code-modernization:modernize billing --source <path to the code>`.

**Step 1, inventory.** Claude runs two commands, the second listing the most complex files:

```
scc legacy/billing
scc --by-file -s complexity legacy/billing | head -25
```

From scc's output it keeps the COCOMO figure as a relative scale index only. It disregards "Estimated Schedule Effort" and the dollar lines, which the command calls invalid for agentic modernization because they project a human team's timeline and budget.

**Step 2, technology fingerprint.** Citing file evidence, Claude records languages, frameworks and runtime versions; the build system and manifest locations; data stores (schemas, copybooks, DDL, ORM configs); integration points (queues, APIs, batch interfaces, screen maps); and whether tests exist, with a rough coverage signal.

**Step 3, deep analysis.** Three subagents run in parallel. One `legacy-analyst` maps the 5–12 major functional domains, their files and their dependencies, returning a markdown table and a Mermaid `graph TD` clustered with `subgraph` at no more than about 40 edges, with repo-relative paths and dangling references flagged. A second `legacy-analyst` returns the top 10 technical debt items by remediation value, each with file:line and credential values masked. A `security-auditor` returns a CWE-tagged vulnerability table with file:line and severity, showing any credential only as file:line plus a 2–4 character preview. Claude waits for all three and synthesizes.